Hosting a Claude Managed Agents sandbox on the customer's side still allows wake-up by webhook and the use of memory stores. For memory stores, three identifiers apply: `memory_sync_deletions`, `memory_sync_interval` and `ANTHROPIC_WORK_SECRET`. For the worker side of a self-hosted sandbox, Anthropic's `ant` command-line tool provides this pair:

```
ant beta:worker run
ant beta:worker poll
```